Renewing an access token before it expires is not something an `org:admin` workload on Claude Platform has to code when it uses a client that handles Workload Identity Federation. The first request triggers an exchange of the identity token for an access token, and ahead of expiry the identity token is read again and exchanged again. The Anthropic SDK and the `ant` CLI both work this way. An SDK client gets its federation settings from environment variables when constructed without arguments, as for inference, or from constructor arguments.